A machine learning instructor runs the scoring script for a class demo and plans to compare the result with the table of expected scores in the documentation. A student asks whether the table and the script even use the same model.

They do not. The expected baseline in the knowledge graph evaluation of Anthropic's claude-cookbooks repository was recorded with `claude-haiku-4-5` and the extraction prompt from the guide. The script `eval_extraction.py` now defaults to `claude-haiku-5-5`, so the published ranges describe a different model from the one a default run uses.

The README says to re-run the script to refresh the numbers. From the repository root, with dependencies installed and `ANTHROPIC_API_KEY` set in `.env`, the instructor runs:

```bash
uv run python capabilities/knowledge_graph/evaluation/eval_extraction.py
```

The class should label the table's figures as `claude-haiku-4-5` results.